**Q: I saw something called Parallel in the Claude marketplace. What does it do, and do I have to register before trying it?**

Parallel is a plugin listed in the Claude marketplace at claude.com/marketplace/plugins/parallel. Its listing describes three core jobs: web search, web research, and web scraping for public pages. Web scraping here means pulling data out of pages, such as extracting details from a pricing page.

You don't need to register for the basics. The listing says you can search the web and read pages without an account. Signing in comes up for one of the other features, deep research with citations. The listing page has an "Add to Claude" button for adding the plugin.